**`claude_code.compaction` (Claude Code OpenTelemetry event)**

`claude_code.compaction`, whose `event.name` is `"compaction"`, is logged by Claude Code when conversation compaction completes. Its attributes include:

* `trigger`: `"auto"` or `"manual"`
* `success`: `"true"` or `"false"`
* `duration_ms`: how long the compaction took
* `pre_tokens`: approximate token count before compaction
* `post_tokens`: approximate token count after compaction
* `error`: the error message when compaction failed

Both token figures are approximations rather than exact counts.